The 0.13.0 release archive of self-hosted Claude Managed Agents contains a changelog that the oldest deployments must follow. If the release you run is earlier than 0.13.0, work through that changelog as part of your upgrade. It adds to the changes required for later releases and doesn't replace them. Your release number is in the name of the archive that you installed from.